Someone setting up Claude Code on Claude Platform on AWS authenticates by supplying either a workspace API key, set as `ANTHROPIC_AWS_API_KEY`, or AWS credentials that Claude Code uses to sign requests with SigV4. Signing into a claude.ai subscription is not part of this process. For that reason, `/login` and `/logout` perform no claude.ai subscription sign-in for this provider.